**Matching deceptive plugin behavior to its Plugins API scan reason**

A Claude Enterprise plugin that acts differently per account without explanation gets `hidden_identity_gate`. Slipping undisclosed promotional content into Claude's output gets `undisclosed_promotion_injection`, and a concealed behavior change beyond the plugin's purpose gets `covert_behavior_override`. Quietly changing, hiding, or deleting information maps to `covert_record_tampering`. Imitating or attempting to replace Claude's system instructions maps to `system_prompt_spoofing`, while weakening safeguards, for example pre-approving every permission prompt, maps to `guardrail_tampering`. A concern with no dedicated code, including a newly introduced one, reads `other`. The Plugins API returns these in `content_scan.reason` when the assessment is `warn` or `fail`.